**Q: Does order matter between sending a prompt and subscribing to events in Claude Managed Agents? I assumed the stream would replay whatever I'd missed, so in PHP I send first and connect afterwards.**

Order matters, because the session event stream delivers only events that happen after it has been opened. Anything emitted between your send and your connect won't come through that stream. Use the stream-first pattern: open the stream, then send the `user.message` event.

```php
$streamingClient = new GuzzleHttp\Client(['stream' => true]);

$stream = $client->beta->sessions->events->streamStream(
    $session->id,
    requestOptions: ['transporter' => $streamingClient],
);

$client->beta->sessions->events->send(
    $session->id,
    events: [[
        'type' => 'user.message',
        'content' => [['type' => 'text', 'text' => 'Summarize the repo README']],
    ]],
);
```

With both calls made in that order, start iterating `$stream`.